**The model has to call my lookup tool. How, on Claude Fable 5.2?**

*First project with tool use. A tutorial for Claude Opus 5 told me to name the tool in `tool_choice`, but Claude Fable 5.2 sends back a 400.*

Forced tool choice, meaning `tool_choice` set to `any` or `tool`, works on Claude Opus 5 and is rejected by Claude Fable 5.2. You have two replacements. One is to set `tool_choice` to `auto`, tell the model explicitly to call the lookup tool, and mark your tools `strict: true`. The other is to use JSON outputs.

Organizations with customer-managed encryption keys are the exception: strict tool use and JSON outputs aren't available to them on Claude Fable 5.2. They use `auto` and the instruction only, and validate the tool input in their own code.